An analyst at an investment firm has a folder of material on a possible deal and has to hand a written memo to the partners. So far he has only asked his AI assistant questions, and he wants it to produce the document itself. Anthropic's Claude Cowork maturity model, part of the guide "Deploying Claude across your organization," calls this Level 1: building something. At Level 1, Claude reads the user's files and connects to their tools to create something new, such as a deck, an email, a spreadsheet or a diagram. The guide's example prompt matches his job:

```
Here's the deal folder. Draft an investment memo.
```

This differs from Level 0, where Cowork is used as a chat Q&A and the result is an answer to a question. At Level 1 the result is a new piece of work drawn from his own data and systems.